Someone who wants to find charities and learn about them inside a Claude conversation needs a source of nonprofit information for Claude to consult. Benevity maintains a database of verified nonprofit organizations, and subscribers on Pro, Max, Ultra, Team, or Enterprise plans can give Claude access to it. The feature that opens that database for discovery and research is the Benevity connector.